**Q: How do I see the baseline vs v1 numbers for the recorded single-agent-loop-kit support-desk run?**

Change into `examples/support-desk` in your copy of `anthropics/single-agent-loop-kit` and run the kit's comparison script:

```bash
python3 ../../skill/scripts/compare.py example-run/results baseline v1
```

The paths are relative, so the working directory has to be `examples/support-desk`. Here `baseline` is the Tamberwick Home support desk as it started, and `v1` is the variant with the returns subagent folded into the main agent. The command prints the results from the logs recorded on 2026-10-08. You need it because the measured results were removed from the run's write-up and from `plan/PLAN.md` after the run.